Revising a section, adjusting the tone or producing a variation for a different channel are the three follow-ups Claude is told to offer once a marketing draft is delivered through Anthropic's marketing plugin. Between the draft and that question, Claude briefly states which brand voice and tone it applied, gives any SEO recommendations if the piece is web content, and suggests next steps, "Add customer quotes" being one example. This closing sequence is set by the draft-content skill in the GitHub repository anthropics/knowledge-work-plugins.